# Decision guide: which `match` field expresses which test

Federation rules listed by the `anthropic_federation_rules` data source of the Anthropic Terraform provider (public beta) each carry a `match` attribute. It states what a verified JWT (JSON Web Token) must satisfy before the rule applies. Its fields are `audience`, `claims`, `condition` and `subject_prefix`, and all populated ones must pass, so filling in more fields adds more requirements. The questions below sort out three of the four; `audience` covers the `aud` claim.

**Is the test about the `sub` claim?** That is the job of `subject_prefix`. A value such as the documentation's placeholder `repo:my-org/my-repo:ref:refs/heads/main` is matched exactly. A value that ends with `*` is treated as a prefix instead.

**Is it an equality test on a top-level claim whose value is a string?** The `claims` field fits. It is a map of strings holding `{claim: value}` pairs, each compared exactly with a top-level claim.

**Is the claim's value something other than a string?** The `claims` map cannot match it, because it handles only string-valued claims. The `condition` field is the one for non-string claims.

**Does the logic go beyond what the structural fields can express?** This also belongs in `condition`, which holds a CEL expression over the claims. Three limits apply to it:

1. It must evaluate to a boolean.
2. It may reference only the `claims` variable.
3. It cannot be constantly true; an expression such as `true` is rejected with a 400.

The name `claims` has two uses here. It is the exact-match map inside `match`, and it is also the one variable that a `condition` expression may reference.